# Code review: upgrading Anthropic.GoogleCloud from 0.2.0 to 1.0.0

**Pull request:** Move a C# service from version 0.2.0 to version 1.0.0 of Anthropic.GoogleCloud, the Anthropic C# SDK's Google Cloud package, and start collecting the SDK's OpenTelemetry spans (records of individual operations).

**Comment 1, on the version bump.** The description calls this upgrade routine. Please reword it. Version 1.0.0, released on 2026-10-21, added support for API version 2026-10-21, and that addition was flagged as a breaking change. I would like to see the service tested against 1.0.0 before we merge.

**Comment 2, on the skipped release.** Going straight from 0.2.0 to 1.0.0 passes over 0.3.0, which came out on 2026-10-20. In that release the Google Cloud integration began to use the v1 endpoints, and the organization endpoint was added. Mention both changes in the description so that readers see the full distance between the two versions.

**Comment 3, on the tracer provider.** The change registers this name with the tracer provider, the object that is told which sources to collect spans from:

```text
com.anthropic.sdk.csharp
```

The name given when tracing shipped in 0.2.0 on 2026-10-14 ended in an asterisk. Please register `com.anthropic.sdk.csharp*` exactly.

**Comment 4, on client initialization.** The client is still initialized with this line:

```csharp
OpenTelemetry = false
```

That setting was one of the two ways that 0.2.0 provided to disable tracing, so it works against the goal of collecting spans and should be removed. The other way was setting `ANTHROPIC_OPEN_TELEMETRY=false`, so confirm that this is not set for the service either.

**Verdict:** Changes requested.